A marketing lead named Jun is sketching a rollout plan and has one worry. His team has its own way of working, and he wants to know whether the assistant arrives in one fixed form or can be adapted.

Anthropic's Claude Cowork deployment guide, "Deploying Claude across your organization," names three means of adapting it: plugins, skills and commands. With these, the guide says, "Claude becomes even more customizable and capable." The statement comes directly after the guide describes Claude Cowork, which in 2026 brings the agent capability of Claude Code to the desktop for analysts, lawyers, account executives, product managers, marketers and others. Since marketers like Jun are among the users named, he can add a customization line to his plan and list plugins, skills and commands under it as the three things to look into.